`mcp_servers:`, `mcp_toolset` and `vault_ids:` together connect a Claude Managed Agents agent (beta) to the GitHub MCP server in Ruby. The first two belong to `client.beta.agents.create`: one declares the server by name and URL, and the other is a `tools` entry referring to that name. The third belongs to `client.beta.sessions.create` and attaches a vault, the store for credentials. The server declaration holds no auth.

```ruby
agent = client.beta.agents.create(
  name: "GitHub Assistant",
  model: :"claude-opus-5-6",
  mcp_servers: [{type: "url", name: "github", url: "https://api.githubcopilot.com/mcp/"}],
  tools: [{type: "mcp_toolset", mcp_server_name: "github"}]
)

session = client.beta.sessions.create(
  agent: agent.id,
  environment_id: environment.id,
  async_tools: {type: "enabled"},
  vault_ids: [vault.id]
)
```